**Will invalid thinking blocks eventually "heal" if the conversation just keeps going for a few more turns?**

Extra turns don't repair them. On Claude API models with preserved thinking, such as Claude Mythos 5.1, the prefix check compares what comes before each thinking block with what the block's `signature` recorded when Claude produced it. If you edited a tool description and the edit is still in place, the block fails on every later request that includes it.

An earlier success doesn't help either. The beta setting `thinking.block_binding.prefix_mismatch_behavior` (header `thinking-binding-controls-2026-08-01`) acts only on the request that carries it. A `"drop_block"` on turn five has no effect on turn six. If turn six omits the setting and still sends those blocks with the edit present, Claude Mythos 5.1 returns a 400 error.